When an availability error occurs in Claude Code, a single turn can be handled by a different model, provided one has been configured for that purpose. The evidence is a transcript notice, since the `/model` command shows no change for this case. The substitution covers only the affected turn. The option that sets up this one-turn substitute is `--fallback-model`.